**Two similarly named cache fields showed up in my Claude usage object. What's the difference, and which should I chart?**

Chart both, since together they show how effective your prompt caching strategy is. In the Claude API's usage response, `cache_creation_input_tokens` counts new tokens being written to the cache at cache breakpoints (the points set by `cache_control`). `cache_read_input_tokens` counts tokens retrieved from the cache. With the Python SDK you can print them from any response returned by `client.messages.create`:

```python
print(response.usage.model_dump_json())
```

On a first request with nothing cached yet, expect tokens under creation and 0 under reads. Later requests that reuse the prefix report those previously cached tokens under `cache_read_input_tokens`.